**Connecting a project tracking tool to the data plugin**

Teams that track projects in Jira or Confluence are matched by the Atlassian server, the one MCP server that Anthropic's Data Analyst plugin includes for project tracking. Teams on Linear or Asana will find those two products named as other options instead. Whichever tool the user connects, the plugin's files refer to it by the category placeholder `~~project tracker`. The Data Analyst plugin can be found on GitHub in anthropics/knowledge-work-plugins.